**Sending a Claude plugin to a user group**

On a Claude Enterprise plan, a plugin author can add a whole user group in the share dialog instead of naming each person. People who get the plugin only through that group receive it turned off, and it remains off until each of them turns it on. The ability to add a group is available only where an Owner of the organization has turned on **Share with groups**.